Committing with ordinary `git` bash commands was something Anthropic expected Claude to be able to do once the Claude Code GitHub Action offered a way to switch off GPG signing. That switch was intended for environments that do not require signed commits, and the action's beta-era roadmap said it would likely become the default after being added. The roadmap, ROADMAP.md in anthropics/claude-code-action, named the item "Ability to disable commit signing".